A mid-conversation system message is sent from the Anthropic Python SDK as shown here, on a Claude API model that supports it (`MODEL_ID`). `STABLE_SYSTEM` is the top-level system prompt, marked for prompt caching with `cache_control` and left unchanged. After `history`, the earlier turns, come the new `user_message` and then the entry with role `system`.

```python
response = client.messages.create(
    model=MODEL_ID,  # must support mid-conversation system messages
    max_tokens=16000,
    system=[{"type": "text", "text": STABLE_SYSTEM, "cache_control": {"type": "ephemeral"}}],
    messages=history + [
        {"role": "user", "content": user_message},
        {"role": "system", "content": "Terse mode enabled - keep responses under 40 words."},
    ],
)
```